**Q: I copied the whole Claude-3p folder, including `claude-code-sessions/`. That gives me the transcripts of my Code sessions, correct?**

It doesn't. In Claude Desktop on third-party (3P), `claude-code-sessions/` contains only the session records for Code sessions: each session's working folder, settings, title, and sometimes a short summary. The conversation transcripts aren't in that folder or elsewhere in the application-data directory, which is the `Claude-3p` folder you copied.

Claude Code keeps the transcripts in its own store at `~/.claude/projects/`, in your home directory. To have the text of your Code conversations as well as the records, you need a copy of that location too.